**Locating a past Cowork task that search misses**

To get back to a Claude Cowork task from before the switch to the unified Claude experience, a person looks for it by name, since search leaves older Cowork tasks out. The list to open is **Recents** (claude.ai/chats); with the new look, it is **Library**. These steps apply to accounts where chat and Cowork run in a single conversation, meaning Pro, Max, and Ultra plans and Team or Enterprise organizations with **Chat and Cowork unified** enabled.